Two charts at a weather-app company point in opposite directions. Since its automated code reviewer moved to Claude Opus 4.8, precision (how many reported findings are real bugs) has climbed. Recall (how many real bugs get reported) has slipped, and the missing items are mostly minor. The review prompt, which asks the model to be conservative, has not changed.

That shape is a known one. In Anthropic's internal evals, Claude Opus 4.8 is meaningfully better at finding bugs than prior models, with higher recall and higher precision. Under a cautious prompt, however, it can investigate to the same depth while converting fewer of those investigations into reported findings, especially for lower-severity bugs. Precision typically rises, and measured recall can fall even though the underlying ability has improved. The team should revise the prompt's reporting bar before drawing conclusions about the model.